A new museum director can read a bar chart well enough, but turning three columns of figures into what happens to day-to-day work takes her longer than she has. She has been scribbling interpretations in the margins of printouts.

The interactive budget scenario chart that Claude draws in chat does part of that translation. Categories that drop get flagged, so a cut to programs is visible before she clicks anything. Clicking a scenario opens a one-sentence note below the chart that turns the numbers into what they would mean for operations. In her prompt she gives the total, the split and the possible change, and asks for the one-line version of each scenario on click. She should compare each note with her own sense of the museum and tell Claude where it misses.